**Can any Claude Team or Enterprise organization get the computer use beta, or do certain setups rule it out?**

Some organizations can't get it. Anthropic's November 20, 2026 announcement says that computer use, where Claude takes screenshots and works in apps each member approves, isn't available to some organizations, including those with any of these:

- the HIPAA-ready configuration
- Zero Data Retention for Claude Code
- customer-managed encryption keys
- FERPA or K-12 settings

Anthropic introduces these with the word "including," so the list is not presented as exhaustive. Separately, the beta was announced as rolling out gradually and is off by default on Team and Enterprise plans.